# Which Claude Science viewer opens which file?

To work with proteins, molecules or sequences in Claude, ask Claude for a structure, molecule, alignment or genome file. "Get the structure of human hemoglobin as a PDB file" is a typical request. With Claude Science added, you select the file in the chat on a computer. Use your goal to decide what to ask for.

**You want to inspect a 3D shape.** Ask for a `.pdb`, `.cif`, `.mol2` or `.xyz` file. The viewer for proteins and other 3D structures lets you turn the structure, change its style and find residues in its sequence.

**You want to compare small molecules.** Ask for `.mol` or `.sdf`. This viewer compares drawings, formulas and weights.

**You want to study aligned sequences.** Ask for `.aln`, `.sto` or `.afa`. You can search the sequences and change how they are colored.

**You want to look along a genome.** Ask for `.vcf`, `.bed`, `.gff3` or `.gtf`. The genome track viewer jumps to a position and zooms in on variants, genes or regions.

**You only want to look at a protein and haven't added Claude Science.** A protein's `.pdb` or `.cif` file can be viewed in 3D without Claude Science, even on the Free plan, by selecting it in the chat on a computer. Commenting on the structure or converting it takes Claude Science on a paid plan. On Team and Enterprise plans, **Artifacts** must be on, and in some organizations attached files open as text.